**If I have one good crop of an ad, will the Meta Ads Skills - Automations.app plugin just treat it as fine for feeds, Stories and Reels alike?**

No, the relevant skill is written to avoid that assumption. In the Meta Ads Skills - Automations.app plugin for Claude, meta-ads-creative-placement-qa plans Meta creative variants and puts them through QA (quality assurance) for three kinds of placement: feeds, Stories and Reels. The marketplace listing says it does this "without assuming one crop or format works everywhere." A crop that suits a feed is therefore not taken to suit Stories or Reels automatically, and the same holds for a format.